**Remote connector conditions for sign-up with Claude**

A remote connector is the only kind that can let people sign up with Claude (beta) while they add it, and two further conditions apply to it. Its listing needs **Authentication requirement** set to **Always required**. It also cannot present any form in Claude ahead of connecting; a region picker and a field for a server URL are both examples of forms that disqualify it.